**Compliance review item came back without content. Does the API say why?**

Anthropic's beta Compliance review API has a type for this, `BetaComplianceReviewContentUnavailableReason`, which explains why a message's content isn't returned. It takes one of two forms:

- `BetaComplianceReviewContentNotCaptured`
- `BetaComplianceReviewStoredCopyUnavailable`

The messages in question are ones that Anthropic flagged for your organization to review, which you fetch with `GET /v1/compliance/review/items/{item_id}`. That call is meant to give you the message's request and response, and the unavailable reason covers the case where the content is missing. If you are writing handling for missing content, those two variants are the cases to distinguish.